What can you omit when telling a self-hosted Claude Managed Agents server where its cloud model calls run? On `bedrock`, the Region is optional, as the server takes whatever the AWS SDK's default chain finds. On `vertex`, the location in Google Cloud's Agent Platform can never be omitted, and the Google Cloud project can be skipped only if the Google credential already names one. Region and location both go in `inference.region` (`CMA_INFERENCE__REGION`, no default). The project goes in `inference.project_id` (`CMA_INFERENCE__PROJECT_ID`).